Breakout room features in the Zoom Windows Meeting SDK are controlled by roles, and role assignments reach an application through callbacks. The complete workflow in the Zoom plugin (repository anthropics/knowledge-work-plugins) puts the listener in place before anything else and then waits for those role callbacks to arrive. The call that does the setup is `SetupBreakoutRoomListener()`, and the handler that makes it is `OnInMeeting()`.

```cpp
void OnInMeeting() {
    // Set up listener first
    SetupBreakoutRoomListener();
    
    // Wait for role callbacks...
}
```